**Publishing and analyzing Meta ads from a terminal with QuickDesign**

A QuickDesign user may want to turn saved designs into Meta ads, or check how their own Meta ads are performing, from a terminal. Both jobs belong to one command group in the QuickDesign command-line tool (`@quickdesign/cli`). Its publish side handles designs becoming ads, while its analytics side covers the performance of the user's own ads. Underneath, the commands are wrappers around the QuickDesign BFF (backend) routes under `/api/deploy-meta/*`. That group is Deploy Meta, invoked as `quickdesign meta …`.